**When a tenant's session runs on the host's credentials**

A session meant to use a tenant-supplied API key can end up on a credential belonging to you, the host. With the Claude Agent SDK this can occur if that key is empty or only whitespace, or if something like `ANTHROPIC_AUTH_TOKEN` outranks it in authentication precedence. Two of the guards sit in your code: reject blank keys ahead of `query()`, and pass the key through `env` as `ANTHROPIC_API_KEY` (in TypeScript, following the `...process.env` spread). In Python:

```python
from claude_agent_sdk import ClaudeAgentOptions

tenant_key: str = ...

if not tenant_key.strip():
    raise ValueError("Blank API key")

options = ClaudeAgentOptions(env={"ANTHROPIC_API_KEY": tenant_key})
```